**A customer tells me Anthropic already approved them for the Cyber Verification Program, yet their user profile in the Claude API says `pending`. I thought pending always meant "still being reviewed"?**

It has two meanings. When nothing in the profile's Cyber Verification Program standing is `active`, a `programs.cyber.status` of `pending` means either that an application or enrollment is under review, or that what Anthropic approved does not yet apply to this profile. Your customer's case could be the second. A status of `rejected` means the application or enrollment was declined.

Check how you read the beta user profile, too. A list or update response can show a status other than `active` for a profile that reads `active` when retrieved. The `user-profiles-2026-09-04` and earlier beta headers do not return `programs`.